A team running a homework-help app rewrote its system prompt so that Claude would reason less on easy questions. They have been judging the result by how long the replies feel, and nobody agrees on whether anything changed.

The Messages API reports the number directly. With adaptive thinking, where Claude decides for each request whether to think and for how long, the response's usage object has a count at `usage.output_tokens_details.thinking_tokens`:

```json
{
  "usage": {
    "output_tokens": 505,
    "output_tokens_details": {
      "thinking_tokens": 163
    }
  }
}
```

In this response, Claude spent 163 tokens on thinking. Because the decision to think starts over with every request, the team should record `thinking_tokens` across a sample of real student questions. Tracking that sample shows what the new system prompt did.